**Optional fields of `StopHookInput` (Python Agent SDK)**

`StopHookInput`, the input for `Stop` hook events in the Python Agent SDK (`claude-agent-sdk`), declares three fields as `NotRequired`. `last_assistant_message` is a `str` with the text of Claude's last message. `background_tasks` is a `list[BackgroundTaskSummary]` covering in-flight background work in this session. `session_crons` is a `list[SessionCronSummary]` covering session-scoped scheduled tasks. Any of the three keys can be missing.

```python
# Excerpt from StopHookInput
last_assistant_message: NotRequired[str]
background_tasks: NotRequired[list[BackgroundTaskSummary]]
session_crons: NotRequired[list[SessionCronSummary]]
```